**Coordinating email and SMS in Klaviyo**

Planning Klaviyo touches across both email and SMS involves each channel's permissions and frequency controls. One skill available for Claude coordinates the two channels while declining to treat those permissions or controls as interchangeable, according to its marketplace listing. It is among the 12 skills of the Klaviyo Skills – Automations.app plugin, where it is named `klaviyo-email-and-sms-coordination`.